A tools engineer at a construction firm wants his admin dashboard to confirm each barred Claude integration with its name and the time the bar was created. He planned a second lookup to fetch those details.

A successful call to the Set Connector Request Block endpoint (`POST /v1/organizations/connector_request_blocks/{directory_connector_id}`) already contains them. The `200` response is a `BetaConnectorRequestBlock`:

```json
{
  "created_at": "2019-12-27T18:11:19.117Z",
  "directory_connector": {
    "id": "id",
    "description": "description",
    "directory_url": "directory_url",
    "name": "name",
    "type": "directory_connector",
    "url": "url"
  },
  "type": "connector_request_block"
}
```

His dashboard can read `directory_connector.name` and the `created_at` timestamp straight from this body. The outer `type` is `"connector_request_block"`, and the nested one is `"directory_connector"`. The endpoint is in the Connectors API, a beta available to Claude Enterprise organizations only and not to those with HIPAA readiness enabled.